**Finding an organization-wide Claude project after its sharer is removed**

A project that was shared with everyone in a Claude Team or Enterprise organization stays available after the member who shared it is removed. Not every remaining member necessarily gets to change it, because each person's permissions determine whether they can view the project or edit it. Members looking for such a project will find it under the "Team" tab.